In the dashboard that the `tres-recon-gaps` skill (TRES Finance plugin for Claude Code) generates, reconciliation gaps are grouped by asset into collapsible sections. The sections are sorted by absolute net fiat gap, descending. A toolbar offers search, a direction filter and a platform filter. If an asset filter was applied because the user named particular assets, the toolbar must also show a visible badge, for example `Filtered: ETH, USDC`.